# Troubleshooting: Claude appears in a Slack channel with no inviter in the audit log

**Applies to:** Claude Tag, where Claude works in Slack channels and direct messages through the Claude app.

**Symptom.** Slack's audit log has an entry for Claude joining a channel, the entry names no inviter, and nobody in the workspace recalls adding it.

**Cause.** Nothing is misconfigured. For certain joins, Claude uses its own `channels:join` permission. Slack therefore attributes the event to the Claude app, and if a member started it by selecting a button, that selection never shows in Slack's log.

Three paths produce such an entry:

1. Claude suggested a channel in a direct message, and a member selected **Add to channel**.
2. Claude drafted a message in a direct message for a public channel that it didn't belong to, and a member selected **Approve and post**.
3. An admin set an auto-join channel pattern, the name of a public channel matched it, and Claude joined.

Apart from these three, Claude doesn't join a channel unprompted.

**Diagnosis.** The third path is the one that an admin can check from settings. Claude Tag settings have a page for each workspace and a **Slack** page. Open the **Advanced** tab of the workspace's page or of the **Slack** page, and compare the auto-join patterns there with the channel's name. A match is consistent with the pattern having brought Claude in, and the pattern deserves a review if the join was a surprise.

When no pattern fits the name, the two button paths remain. Slack's log can't confirm which member selected a button, so the way to find out is to ask the people who use Claude in direct messages.